The access stack in Claude Academy's AI fluency framework is a compounding stack of four layers, each complementing the rest. Models come first: which ones people can reach and how capable they are. Harnesses are the scaffolding around a model, such as agents and tool permissions. Surfaces are where AI shows up, from a chat window to the tools people already work in. Features are what's switched on, such as memory, projects or connections to the organization's data.